**Briefing: quiz, translation, and link cards in the Claude mobile apps**

**What was announced.** Anthropic's claude.com changelog entry "Quiz, translation, and link cards on mobile" announced that the Claude apps for iPhone and Android can now answer with three kinds of card: quiz cards, translation cards, and link cards. They are like the cards that Claude shows on claude.ai, on the web. The entry files the change under the product Claude and the surface Mobile, and its image shows a quiz card in the iPhone app with the wrong pick marked in red and the right answer, Oxygen, marked in green.

**Status.** The entry described the cards as rolling out.

**Who gets the cards.** The cards are generally available on four plans: Free, Pro, Max, and Team. That availability applies to the latest version of the app, so both the plan and the installed version matter to a person using Claude on an iPhone or an Android phone.

**Admin control.** On a Team plan, admins can turn the quiz, translation, and link cards off in the iPhone and Android apps. The control is the same setting that admins use for these cards on the web, which means that a Team admin who knows the web setting already knows the one that applies to mobile.